To hold down test spending, a developer at a children's audiobook app checks Claude's story blurbs by counting words and searching for the title. Meanwhile she pays a judge to confirm that each story's age band matches one of four fixed labels. Both choices are backwards.

The rule in `/claude-api build-eval` is to pick the cheapest grading method that genuinely measures what the app's owner cares about. For the age band, that is a programmatic check: comparing a label from a closed set is deterministic and free, and it measures the answer itself.

The rule has a limit. Cost should not push a property that needs judgment onto a programmatic check. Whether a blurb makes a parent want to press play is such a property, so it goes to a judge, for example in a pairwise blind comparison of the current blurb against a baseline's.